The `healthcare` plugin from anthropics/healthcare is installed, and an integration engineer now needs to tell its record connector which server to talk to and which app identity to present. The connector, mcp-server-fhir, takes both from environment variables. The engineer opens the plugin's `.mcp.json`, finds the `"fhir"` entry and adds an `env` block with two values. `FHIR_BASE_URL` is the FHIR R4 base URL, and `FHIR_CLIENT_ID` is the SMART client ID that the organization has registered with its electronic health record (EHR) system.

```jsonc
"fhir": {
  "command": "node",
  "args": ["${CLAUDE_PLUGIN_ROOT}/servers/fhir/src/index.mjs"],
  "env": {
    "FHIR_BASE_URL": "https://<your-fhir-r4-base>",
    "FHIR_CLIENT_ID": "<your-org's-SMART-client-id>"
  }
}
```

The entry launches the server with `node` from the plugin's own directory. Since mcp-server-fhir is experimental and pre-release, meant for evaluation against test/sandbox FHIR servers, a sandbox URL is the fitting value.